# Review: OAuth callback settings for a shared MCP Inspector setup

A teammate proposed this setup for running two instances of the MCP Inspector command-line client (CLI) on a remote machine, with the browser on a laptop:

```sh
# used by both CLI instances
export MCP_OAUTH_CALLBACK_URL=http://10.0.0.5:6276/oauth/callback
```

For the Inspector's web client, the proposal also sets the callback path, saved as `oauthCallbackPath` in `client.json`, to `/api/callback`.

**The host will be rejected.** `MCP_OAUTH_CALLBACK_URL` and the `--callback-url` flag do override the callback for the CLI and the terminal interface (TUI), but the URL must bind `localhost`, `127.0.0.0/8` or `[::1]`. The listener takes the authorization code over plaintext `http`, so `10.0.0.5` produces an error that no flag can override.

**The laptop needs another route.** Keep the loopback host and forward the callback port to the machine with the browser. Alternatively, finish the login in a web Inspector; `--print-handoff` prints a `portForwardCmd` covering the web Inspector's ports.

**Both instances claim one port.** Only a single process can hold the default port at a time, and a second concurrent flow fails with `EADDRINUSE`. Assign a separate fixed port to each:

```sh
# first instance
export MCP_OAUTH_CALLBACK_URL=http://127.0.0.1:6276/oauth/callback
# second instance
export MCP_OAUTH_CALLBACK_URL=http://127.0.0.1:6277/oauth/callback
```

When the authorization server supports dynamic redirect-URI registration, `http://127.0.0.1:0/oauth/callback` is also an option, since port `0` requests an OS-assigned ephemeral port.

**The web path breaks a rule.** `oauthCallbackPath` cannot start with `/api`. It must be a plain path beginning with `/`, and it also cannot be `/` alone, be `/healthz`, or end in a file name with an extension. A value such as `/callback` passes.